Mariam is adding live video tutoring to a language-learning app written in Flutter. Before she touches cameras or chat, she wants to know which part of the Zoom Video SDK starts everything up, gets a student into a call and gets them out again, and where the names of events are defined.

The Zoom plugin for Claude, a partner-built plugin in Anthropic's `anthropics/knowledge-work-plugins` repository on GitHub, answers this in its Video SDK Flutter module map. The map lists two modules under "Core". The first, `native_zoom_videosdk`, covers session init, join and leave. The second, `native_zoom_videosdk_event_listener`, holds the `EventType` constants.

Mariam's two questions therefore go to different places. For initializing the SDK, joining a lesson and leaving it, she reads `native_zoom_videosdk`. For the event constants, she opens `native_zoom_videosdk_event_listener`. Media helpers, models and enums appear under separate headings of the map.